A news-digest product adds a new publisher to the sites its agent may read. Starting a session directly now fails with a 400 error, while the nightly run starts normally and has nothing from that publisher.

One mismatch explains both symptoms in Claude Managed Agents (beta). The environment uses `limited` networking, and the new `allowed_domains` entry on an enabled web tool lies outside the environment's `allowed_hosts`. Session creation returns a 400 error in that case, as does a session update that adds such an entry.

Deployments are treated differently. A session that a deployment starts, whether on its schedule or through a manual run, is created regardless, and the tool returns nothing from hosts outside `allowed_hosts`.

The developer either adds the publisher's host to `allowed_hosts`, which also opens it to sandbox code, or removes the entry from `allowed_domains`.